**A setup script that breaks on its second run**

Oskar's skill prepares project folders for a video studio. The bundled script creates a folder and exits with a failure if that folder is already there. One day the agent ran the command twice, and the second run reported a duplicate error even though everything was correctly in place.

Idempotency is the design consideration in Agent Skills that covers this. An idempotent script can be run again without changing the outcome. It matters because agents may retry commands, so a script in a skill's `scripts/` directory cannot count on being called only once. "Create if not exists" is safer than "create and fail on duplicate."

Oskar changes the logic so the script makes the folder only when it is absent and carries on normally when it already exists. A retry then leaves the project in the same state.